**Shapes inside `sources`: one array among objects**

`sources`, in a Claude Tag API channel response, doesn't have a uniform shape. `instructions` is an array, since a channel's instructions join the text of every level. In the example response, `enabled`, `model`, `environment_id`, `guest_policy` and `reply_mode` each hold a single object.

```json
"instructions": [{ "type": "slack_default" }],
"guest_policy": { "type": "default" },
"reply_mode": { "type": "default" }
```

The array is used even here, where only the Slack defaults supply text. The API is a beta limited to Claude Enterprise organizations.